After a tidy-up commit sorted some client options alphabetically, a museum-conservation Q&A tool stopped recovering from declined requests. The Go code compiles, the logs are clean, and requests that Claude Fable 5.2 (`claude-fable-5-2`) refuses now just end.

The sort moved a `bedrock.With...` option ahead of `option.WithMiddleware`. The tool relies on `betafallback.BetaRefusalFallbackMiddleware`, the Claude Go SDK's client-side refusal fallback from `lib/betafallback`, which lets another model take a declined request. When a client is built with a `bedrock.With...` or `vertex.With...` option, that middleware works only if `anthropic.NewClient` receives it first.

```go
client := anthropic.NewClient(
    option.WithMiddleware(betafallback.BetaRefusalFallbackMiddleware(...)), // first
    // the bedrock.With... or vertex.With... option goes after
)
```

Two placements fail without any error: after the platform option, and on one individual call. Restoring the original order in the constructor is the fix, and moving the middleware to the call site would leave it inactive.